**Q: How many tools does the Whimsical plugin give Claude, and what are they called?**

The Whimsical plugin's Claude marketplace listing shows 24 tools. In the listed order, they are:

- search
- fetch
- get_resources
- how_to
- create_resource
- add_board_content
- edit_board
- edit_doc
- edit_mindmap
- edit_sequence_diagram
- edit_flowchart
- edit_wireframe
- layout_flowchart
- arrange_objects
- copy_resource
- move_resource
- update_resource
- delete_resource
- get_comments
- edit_comment
- get_history
- get_user_view
- send_feedback
- upload_attachments

The listing gives these tools by name only, without parameters or individual descriptions. Together they make up a plugin for creating and editing diagrams and docs in a Whimsical workspace.